Building a timeline from Access Transparency events in the Compliance API Activity Feed means choosing between two RFC 3339 timestamps on each `anthropic_access` activity. The view by Anthropic personnel may have happened before the event showed up in the feed, and showing up generally follows recording by a short interval but can take longer. For the time the access occurred, read `accessed_at`. For the time Anthropic recorded it, read `created_at`.